# Matching a control to a need in Claude Code

Version 2.1.352 (December 17, 2026) added or changed four controls over what Claude Code may do. Each answers a different requirement.

**Need: stop or confirm an MCP call depending on one argument.** Put a deny or ask rule in a settings file, naming the parameter:

```
mcp__github__create_pull_request(repo:acme*)
```

Rules on a single parameter of an MCP tool became supported in settings files with this release. The example ties the rule to the `repo` parameter.

**Need: let a sandboxed command talk to a local service.** On macOS, `sandbox.network.allowLocalPorts` was added for this purpose. It opens the specific localhost ports you choose to sandboxed commands.

**Need: have everyone run the organization's approved copy of a plugin.** The `pluginRedirects` managed setting shifts users from a plugin to a vetted copy in a marketplace that the organization manages. The enabled state is retained, and so are options that aren't secret.

**Need: understand how auto mode treats recursive deletes.** An ask rule alone stopped deciding the outcome. In places where you can allow a blocked command, the order became:

1. Auto mode's safety check flags the recursive delete.
2. Auto mode blocks it, even though an ask rule covers it.
3. You allow a retry.
4. The ask rule's prompt opens.